Unified Claude, which Anthropic released in public beta for Team and Enterprise organizations on October 8, 2026, combines chat and Cowork into one place to work. Its practical effect falls on the start of a session. A member of an organization that has unified Claude turned on no longer has to choose between chat and Cowork before beginning.